**Optiver before and after Claude: four workloads compared**

Anthropic's case study on Optiver, a trading firm that uses Claude Code, reports changes in four kinds of work. Each figure carries its own qualification.

| Workload | Before | With Claude | Qualification |
|---|---|---|---|
| Connecting to a new exchange | About four weeks | About one week (4x faster) | Optiver's own figure |
| Large-scale exchange connectivity projects | About two years of developer time | 60 to 90 days | Certain projects, compared with a year earlier |
| C to C++ migration of an options trading system | Several years | Several months | The "before" is Optiver's estimate for two years earlier |
| Backtest memory use | Waste-finding began with an engineer's hunch | 30% less memory | Early results |

The four-week baseline covered reading the exchange's protocol, building the session-management component (the software for login, heartbeats, message sequencing and error recovery), testing, expert review and certification. David Gross, Head of Options Technology, said it resembled earlier work "but never quite identically, so the repetition never fully collapsed into reuse." In the one-week process, about 90% of agent output was ready for engineer review and the other 10% required cleanup.

The migration involved roughly 10 million line changes. Nearly all of them were made by an automatic rewriting tool that engineers built with Claude Code. Coding agents repaired what the tests flagged and handled most code review, with engineers checking them and one engineer overseeing the project.

Backtesting replays historical market data through a trading model to show how it would have performed, and it consumes a lot of memory. Optiver's engineers now set the goal, and Claude measures, traces and fixes inefficiencies with the firm's internal profiling tools. Lower memory use lets more backtests run on the same machines.